**Q: Is Claude Fable 5 a "give it a perfect spec" model or a "figure it out yourself" model?**

Both, and it improves on Claude Opus 4.8 in each mode. Given a complex, well-specified problem, Claude Fable 5 has better first-shot correctness, meaning the first attempt is more often right. Given a complex, multithreaded request, one with several strands tangled together, it performs well when asked to determine the next steps.

So a detailed spec and a loose request are both reasonable inputs. One behavior to watch on the ambiguous side is overplanning. An instruction that begins "When you have enough information to act, act." helps keep Claude Fable 5 from planning longer than the task needs.